To hand a task to an agent on a self-hosted Claude Managed Agents release later than 0.16.0, put it in a `user.message`. These releases don't offer outcomes, so a client that still sends `user.define_outcome` gets a `400` response. Timing matters for work in progress too: an outcome left open when the upgrade happens never receives its verdict, so wait for those to complete first.